A moving company's quoting assistant asks Claude Opus 5.6 to turn a customer's furniture list into a call to its pricing tool. Small apartments work fine. For large houses, the reply breaks off partway and no quote appears. The developer suspects the pricing code.

The Claude Messages API response shows the real cause in its `stop_reason` field, which reads `max_tokens`. The `max_tokens` request parameter is the limit on the response, and Claude hit it during tool use. The remedy is to send the request again with a higher value. With the Anthropic Python SDK, a request that was cut off at 1024 can be retried like this, where `tools` and `messages` are the same values as before:

```python
import anthropic

message = anthropic.Anthropic().messages.create(
    model="claude-opus-5-6",
    max_tokens=4096,
    tools=tools,
    messages=messages,
)
```

The number 4096 is only an illustration of a larger limit.